An `.env` file that says nothing about workspace retention still leaves idle cleanup on in self-hosted Claude Managed Agents on Docker Compose: an idle session's `/workspace` files are deleted under a default 7-day limit. A rollback therefore needs an explicit zero in the old and new `.env` files alike, even where the old release has no idle cleanup, for which it is harmless. Any existing value in the new file gets written down first. The line is `CMA_SANDBOX_WORKSPACE_KEEP=0`. Because the terminal's value wins over that `0`, the redeploy is preceded by `unset CMA_SANDBOX_WORKSPACE_KEEP`.